**Can an MCP client skip repeated status checks?**

A Model Context Protocol client that would rather not keep asking about a long-running task can stop doing so when the server supports pushed status updates, sent as `notifications/tasks`. In that case the client may depend on the notifications alone. Otherwise it follows the task with the default method of the MCP Tasks extension, which is polling with `tasks/get`.